Between client calls, a solo developer who builds a wedding-seating planner needs to check on her Claude API resources. She already works in Claude Code all day, and she would rather describe what she wants than stop to recall command names and flags.

Claude Code can run the `ant` CLI, the command-line tool for the Claude API, on her behalf. She writes a plain-language request, and Claude Code operates on her API resources directly. A request could be as short as "List my recent agent sessions and summarize which ones errored."

One condition has to be met first: the `ant` CLI must be installed and authenticated. Once both are done, Claude Code issues the `ant` commands itself and uses their results to answer her.